# Worked example: an inventory tool built on beta reads in anthropic-sdk-go

A developer wants a Go command that fetches the organization record and then lists dreams, tunnels, compliance review cases and compliance review notices. All of these are beta resources under `client.Beta` in the Anthropic Go SDK. Each params variable below has the type shown in its comment.

```go
org, err := client.Beta.Organization.Get(ctx)
dreams, err := client.Beta.Dreams.List(ctx, p1)                      // anthropic.BetaDreamListParams
tunnels, err := client.Beta.Tunnels.List(ctx, p2)                    // anthropic.BetaTunnelListParams
cases, err := client.Beta.Compliance.Review.Cases.List(ctx, p3)      // anthropic.BetaComplianceReviewCaseListParams
notices, err := client.Beta.Compliance.Review.Notices.List(ctx, p4)  // anthropic.BetaComplianceReviewNoticeListParams
```

The first call needs only the context, with no organization ID or params struct. It requests GET /v1/organizations/me and returns `(*anthropic.BetaOrganization, error)`.

The four list calls request GET /v1/dreams, GET /v1/tunnels, GET /v1/compliance/review/cases and GET /v1/compliance/review/notices. Each returns a `*pagination.PageCursor` typed by its element: `anthropic.BetaDream`, `anthropic.BetaTunnel`, `anthropic.BetaComplianceReviewCase` and `anthropic.BetaComplianceReviewNotice`.

Next the developer adds a detail mode that accepts one ID:

- For a dream, `Dreams.Get(ctx, dreamID, anthropic.BetaDreamGetParams)` calls GET /v1/dreams/{dream_id} and returns `*anthropic.BetaDream`.
- A tunnel comes from `Tunnels.Get(ctx, tunnelID, anthropic.BetaTunnelGetParams)`, which calls GET /v1/tunnels/{tunnel_id}. It returns `*anthropic.BetaTunnel`, the same type that `Tunnels.New(ctx, anthropic.BetaTunnelNewParams)` returns from POST /v1/tunnels.
- `Cases.Get(ctx, caseID, anthropic.BetaComplianceReviewCaseGetParams)` calls GET /v1/compliance/review/cases/{case_id} and returns `*anthropic.BetaComplianceReviewCase`.

Notices get no detail mode, since `List` is the only method that the Notices service has.